**Q: `AnthropicBedrock()` always defaulted to `us-east-1` for me. On `anthropic` 1.x it throws `ValueError`. Bug?**

That is intended. `AnthropicBedrock()` and `AsyncAnthropicBedrock()` used to warn and fall back to `us-east-1`; in the `anthropic` Python SDK 1.x they raise `ValueError` at construction when no region is configured. The SDK checks `aws_region=`, then `AWS_REGION` / `AWS_DEFAULT_REGION`, then the region of the boto3 session or `aws_profile`.

If the old default is really the region you were using, state it:

```python
from anthropic import AnthropicBedrock

client = AnthropicBedrock(aws_region="us-east-1")
```

Check your Bedrock streaming code too. Event types unknown to the SDK are now skipped, and the only known case is the `amazon-bedrock-invocationMetrics` frame. Code that consumed it no longer receives it, and code that filtered it out can be deleted.